When a chatbot built on the Claude API takes an action because Claude called a tool, such as saving a note, the application can gain an extra layer of reliability and safety by confirming first that the tool input conforms to the expected schema. In Python, one way to get that layer is to define clear Pydantic models and validate Claude's input against them. The Claude Cookbook made this point on April 12, 2024, in its recipe on Pydantic and Anthropic tool use, which applies the technique to a `save_note` tool.